Framing in a talking-avatar video segment can be handled in two ways without camera-motion verbs: describe how the first frame is composed, or say nothing about framing when the segment should keep the reference image's natural framing. Camera-motion verbs themselves are ruled out of segment prompts. That guidance belongs to the QuickDesign skill's UGC video pipeline, which generates each segment with Seedance 2.0 R2V (reference-to-video).